An engineer wiring a team-usage report for a design agency holds two Anthropic keys and does not know which one can read the organization's record of sign-ins, chats, and uploads.

That record is the Activity Feed of the Compliance API, and access to it depends on a scope, a permission carried by the key. The required scope is `read:compliance_activities`. Two key types can make the call:

- A Compliance Access Key, which begins with `sk-ant-api01-...`, provided it carries this scope.
- An Admin API key, which begins with `sk-ant-admin01-...`.

The prefix tells the engineer which type each key is. For a Compliance Access Key, the prefix alone does not settle the question, because the key must also carry `read:compliance_activities` before it can call `GET /v1/compliance/activities`.